**Where do sessions started from Slack run?**

*Q: Our team just started using Claude from Slack. Is there some separate sandbox for that, or does it share what we set up for Claude Code on the web?*

It shares it. The feature is Claude Tag, and the sessions Claude starts from Slack run in the same cloud environments as other Claude Code cloud sessions. A cloud environment is the configuration a session runs in: its network access level, environment variables, network secrets and setup script. The environments available at claude.ai/code, in the Desktop app, in the Claude mobile app and through `claude --cloud` also apply to Claude Tag.

You can choose which environment a given Claude Tag channel uses. Cloud sessions are available on Pro, Max, Ultra and Team plans, and for Enterprise users with a seat that includes Claude Code.